An in-house lawyer finds another vendor's confidentiality agreement in her inbox and has to compare it, clause by clause, with what her company normally accepts. She would like a first pass done before she opens the document, without giving up the final say.

Cyera's legal team set up that arrangement, according to Anthropic's case study of the cybersecurity company. On day one, the team launched a plugin for Claude Cowork, Anthropic's agentic tool for non-technical knowledge work, containing 20 playbooks. When a vendor's non-disclosure agreement (NDA) comes in, the plugin assesses it against Cyera's positions and checks whether terms overstep or run too weak. It then drafts response bullets. The plugin pre-reviews the NDA, and a lawyer still reviews those bullets and sends the response.